Not every event in a Claude API stream is a content block event. For the remaining start, delta and stop events, C# code uses the short TryPick names on `RawMessageStreamEvent`, the C# SDK's streaming event type. A developer might expect "Message" or "Raw" somewhere in those names, but that prefix is left out. What remains after `TryPick` is a single word, giving `TryPickStart`, `TryPickDelta` and `TryPickStop`.